Editing, formatting, checking and brand-checking slides and decks in PowerPoint are the tasks covered by a skill that comes with the Auxi plugin for Claude. The skill teaches Claude which auxi tool answers which request and operates PowerPoint through auxi. It shares its name with the service it drives, written in lowercase as "auxi". Most of those tools work only while the auxi add-in is running in PowerPoint.